To let the Zoom client load URLs from a domain for a Zoom App, a developer starts in Marketplace and opens the app. From there the route continues through Feature, then Zoom App, and ends at Add Allow List. The Zoom Apps architecture guide in the Zoom plugin identifies this as the place where the app's domain allowlist is configured.